Starting a subscription at the present moment, with no past events replayed, works the same way in every delivery mode of MCP events (poll, push and webhook). The server replies with a new opaque position marker for the current point in the stream, unless the event type lacks replay, in which case it returns `null`. SEP-3415, the Events extension (created 2026-10-05, status Final), calls the server-managed marker a cursor, and the client requests this start by sending `cursor: null`.